An operations engineer turns on strict checking in a file server, then enables a setting for older clients and a troubleshooting switch. He wonders whether strict checking still applies everywhere.

Two patterns in the Configuration Interaction Audit, stage 3 of the attack-surface-analysis skill in the Claude Security plugin for Claude Code, target this worry. A fallback downgrade is a strict option paired with a compat or legacy option whose path skips the strict check; the setting for older clients could create one. Mode crossover is debug, test or maintenance options weakening enforcement when combined with normal serving options; the troubleshooting switch could cause that. Claude checks the code for both patterns, since the audit classifies options by where they are read and never by name.